To specify which Cloud Storage buckets a Google Cloud project uses for Enterprise Frontier Safeguards (EFS, in beta), a developer makes calls on the Claude API, even though EFS is being set up for Google Cloud's Agent Platform. Cloud KMS keys, which are optional, are configured the same way. Agent Platform is not where these calls go. The interface for both settings is the beta data controls API.